For a carpentry quoting assistant in Ruby, a developer wrote a loop by hand: send the question, notice that Claude wants a calculation, run it, send the result back, repeat. The loop keeps growing bugs.

The tool runner in the Anthropic Ruby SDK handles this tool execution loop automatically. It is called under the beta namespace as `anthropic.beta.messages.tool_runner`, and `tools` holds instances of `Anthropic::BaseTool` subclasses:

```ruby
anthropic = Anthropic::Client.new

class AreaInput < Anthropic::BaseModel
  required :width, Float
  required :length, Float
end

class Area < Anthropic::BaseTool
  input_schema AreaInput

  def call(input)
    input.width * input.length
  end
end

anthropic.beta.messages.tool_runner(
  model: Anthropic::Model::CLAUDE_OPUS_5_6,
  max_tokens: 1024,
  messages: [{role: "user", content: "What's the area of a 15 by 7 deck?"}],
  tools: [Area.new]
).each_message { |message| puts message.content }
```

The list contains `Area.new`, an instance of the class. `each_message` hands every message to the block, which prints its content.